Two causes explain a Claude client that has fallback set up but never makes a second attempt after a refusal. One is a list with no fallback models in it, which switches the retrying off. The other is a call made outside the SDK's beta namespace, which is left as it is. The beta client-side fallback middleware works only when the list has entries and the request goes through the beta Messages method, such as `client.beta.messages.create`.